**Hiding bypass permissions mode from the VS Code picker**

Bypass permissions mode can be kept out of the permission mode picker in VS Code by giving one Claude Code setting the value `disable`. What counts is the user's effective settings, and managed/policy settings are included in those. The setting is `permissions.disableBypassPermissionsMode`, which the VS Code picker has respected since Claude Code 2.1.69.